Kwame builds new names for stored notes by joining folder names in code, and his test output shows results such as `clients/acme`, `/clients//acme` and `/clients/../archive`. He wants to know which of these he can send when renaming a note.

None of the three is valid for the `path` parameter of the beta Update a Memory endpoint on Amazon Bedrock, which renames a memory (a text document in a memory store). A path must start with `/`, which rules out the first. It has 1 to 20 segments, the parts between slashes, and no segment can be empty, which rules out the second. A segment also can't be `.` or `..`, which rules out the third. This body follows the rules:

```json
{"path": "/clients/acme"}
```

Paths are case-sensitive, so his code should treat `/Clients/acme` and `/clients/acme` as different paths.